**Q: My setup script pipes input into `claude auth login`, and it ends with "Couldn't start the local listener that receives the browser sign-in. Try again." What are my options?**

That message means the Claude Code sign-in stopped because the port on `127.0.0.1` that receives the browser's sign-in result couldn't be opened. Piping input into `claude auth login` is one case where the sign-in stops like this.

First, run the same command again. If it stops the same way, you have two routes. You can sign in with a token or API key instead of the browser, using the `CLAUDE_CODE_OAUTH_TOKEN` or `ANTHROPIC_API_KEY` environment variable. Or, since you piped input, run `claude auth login` directly in a terminal so it can take a pasted code.